**`governed git: GIT_SSL_CAINFO is set` and `governed git: GIT_SSL_NO_VERIFY is set`**

These strings begin a `[runner:warn]` line that a Claude Code self-hosted runner (v2.1.283 or later) logs for each session using Anthropic-managed git when the named variable is set. The line says what the runner did with that variable for its own git, for git inside the session, and for your lifecycle hooks. It ends with whether you need to change anything. Self-hosted environments are in public beta on Team and Enterprise plans.